**How to request a feature for a Wix CLI app with the Wix plugin for Claude**

These steps apply to developers who use the Wix plugin from the Claude marketplace to work on a Wix CLI app.

**1. Ask Claude for the feature.** Describe what should be built for the app. The plugin's orchestrator skill, the skill that coordinates the work, activates automatically when such a request is made.

**2. Phrase the request as a concrete task.** The plugin's listing suggests these prompts:

- "Create a dashboard page for managing customer orders"
- "Add a backend API endpoint for handling form submissions"
- "Build a site widget that displays a product carousel"
- "Add a service plugin for custom shipping rate calculations"
- "Set up a data collection for storing user reviews"
- "Create a dashboard modal for editing product details"

**3. Let the orchestrator run.** It does three things by itself. First it determines which extension type is right for the use case. Then it spawns implementation sub-agents, the agents that carry out the implementation. Finally it validates the result.

**4. Read the end of the task for manual steps.** Extension registration, TypeScript validation and build checks are handled by the plugin automatically. If something still has to be done by hand, the plugin surfaces it when the task ends. The listing's example of such a step is enabling capabilities in the Wix dashboard.